# How to run stable and early-access channels for Claude Code plugins

A marketplace is a catalog of plugins that Claude Code fetches from a git repository, a URL, or a local path. Release channels are built from two of them.

1. Host two marketplaces that point at different refs of the same plugins, for example `stable-tools` and `latest-tools`.

2. Write the setting for the stable group. The `extraKnownMarketplaces` key registers a marketplace on each machine that receives it:

```json
{
  "extraKnownMarketplaces": {
    "stable-tools": {
      "source": { "source": "github", "repo": "your-org/stable-tools" },
      "autoUpdate": true
    }
  }
}
```

3. Write the same setting for the early-access group, naming `latest-tools` instead.

4. Deliver each setting to its group. The current settings schema has no dedicated key that aims a plugin setting at one user or group, so each group must receive settings of its own, by one of three routes:
   * **Endpoint-managed settings:** deploy a separate managed settings file or MDM profile to each group's devices. Where a device also has an organization-wide source, check which source applies.
   * **Claude apps gateway:** define one gateway policy for each group.
   * **Server-managed settings:** on an Enterprise plan, give each group its own configuration in the admin console.

5. With the gateway, check the order of the policies. Its default is to apply the first policy that matches a user, so an early-access tester who matches a broader policy placed higher in the list gets that broader policy. Arrange them so that every user meets their group's policy first. The `extraKnownMarketplaces` maps of different gateway policies are not merged, which means a group that needs `latest-tools` and another marketplace must have both listed in its own map.